On Tuesday morning, Grace removed a model from the **Allowed models** of a seat tier in Claude for Government. By ten, her inbox held several messages: staff still saw the model in Claude Desktop, picked it, and got errors.

Two clocks are involved. When an administrator edits a tier's allowed models, access changes straight away. The model picker in Claude Desktop, however, reflects the change only the next time the member starts the app. Members who left the app running kept seeing an entry that no longer worked, and the app can show **Access denied** in that case.

After removing a model, Grace should tell affected members to fully quit and reopen Claude Desktop, then choose another model from the refreshed list.